**A customer asks, "Which region should we use?"**

Answer that question with two items, and deliver them before the customer commits to a region. The first is the list of regions that are supported on their cloud: AWS regions for an Amazon S3 bucket, Cloud Storage regions for a Google Cloud Storage bucket. The second concerns policy. AWS customers check whether an organization policy blocks Anthropic, and Google Cloud customers get a set of organization policies to go through. Both belong to preparing a customer's own bucket for Enterprise Frontier Safeguards (EFS) on Claude Platform.